# The `SubagentStart` hook event in Claude Code

`SubagentStart` is a hook event tied to subagent activity. It runs in three situations: when Claude spawns a subagent with the Agent tool, when Claude resumes a subagent, and each time an in-process agent team teammate handles a new message. The hook can therefore run more than once for the same agent. For the built-in `web-fetch` subagent, Claude Code runs only the `SubagentStart` hooks that come from managed settings.